A grocery-delivery company calls Claude through Claude Models on Google Cloud (Anthropic managed) to suggest substitutions for out-of-stock items. To see those requests in its monitoring tool, the team wrapped every call in home-made logging code.

Since December 15, 2026, Claude API tracing is available on Claude Models on Google Cloud (Anthropic managed). The API itself exports OpenTelemetry spans, which are timed records of operations, for the company's requests. It sends them to a destination that the company adds.

The person setting it up needs this role:

```
roles/claude.admin
```

With that role, there are two ways to add the OpenTelemetry destination: in the Claude Console, or with the Admin API. The Console suits a one-time setup, and the Admin API suits a team that scripts its configuration. Once the destination exists, the API exports spans for the substitution requests to it.